**I assumed the safest custom skill is one that asks my permission before each step. Is that what Claude builds in the Small Business plugin?**

That is not what it is told to build. The build-agent skill in Anthropic's Small Business plugin, which writes reusable skills from an owner's routine tasks, tells Claude not to put an approval gate on every step. An approval gate is a point where the skill stops and waits for the owner's go-ahead. The reasoning given is: "Nine approvals is worse than doing it by hand." Gates belong on steps that send, spend, publish or delete, and on steps where the owner hesitated. The remaining steps are left to run without a pause.